An archivist is sending 2000×1500 scans of old shipping ledgers to the Claude API, and he wants the handwriting to arrive at full size. He needs to know which model can take the scans without shrinking them.

The answer depends on the model's resolution tier. Claude counts an image in visual tokens, one per 28×28-pixel patch, and each tier sets two limits:

- **Standard tier:** no side may exceed 1568 pixels, and an image may cost at most 1568 visual tokens.
- **High-resolution tier** (models such as claude-fable-5 and claude-sonnet-5): 2576 pixels and 4784 visual tokens.

His scans are 72 by 54 patches, or 3888 visual tokens. They break both standard-tier limits and fit both high-resolution limits, so claude-fable-5 or claude-sonnet-5 sees them unshrunk. A standard-tier model would see an automatically scaled-down copy.